An operations engineer named Rafael is drafting a runbook for on-call staff who may need to kill a credential in a hurry. He wants a short list of the failures they could run into, so that nobody is surprised at three in the morning.

For the Claude API's Revoke API Key endpoint, `POST /v1/organizations/api_keys/{api_key_id}/revoke`, two error codes are specific to the call: `api_key_requester_unconfirmed` and `sandbox_egress_restricted`. Both come with HTTP status 403, so the status alone doesn't tell them apart; the code itself is the value of `error.details.error_code` in the response body.

Those two are not the whole list, since the endpoint, like any method, can also return the general HTTP errors. Rafael adds a note for the 5xx case: the key might still work, so the request should be sent again.